WACC, the weighted average cost of capital, equals the cost of equity times the equity weight plus the after-tax cost of debt times the debt weight. Both weights share one denominator, enterprise value, defined as market cap plus net debt. Market cap, the current stock price multiplied by shares outstanding, is the numerator for the equity weight. Net debt, total debt less cash and equivalents, is the numerator for the debt weight. This construction is the one laid out for Claude in the dcf-model skill of the model-builder plugin in Anthropic's financial-services GitHub repository.